**Mapping the dbt plugin's browsing features to its tool names**

According to its Claude marketplace listing, the dbt plugin for Claude lets users browse models, sources and lineage, query metrics from the dbt semantic layer, and trigger jobs on the dbt platform. The browsing part can be compared with the tool names that the listing publishes, which fall into a model group and a wider project-discovery group.

| What the listing says users can browse | Listed tools whose names match |
|---|---|
| Models | `get_all_models`, `get_mart_models`, `get_model_details`, `get_model_parents`, `get_model_children`, `get_related_models`, `get_model_health`, `get_model_performance` |
| Sources | `get_all_sources` |
| Lineage | `get_lineage` |

Models have the largest share, with eight tools. Two names refer to sets of models (`get_all_models` and `get_mart_models`). Three refer to relationships (`get_model_parents`, `get_model_children` and `get_related_models`). The remaining three refer to details, health and performance (`get_model_details`, `get_model_health` and `get_model_performance`).

The project-discovery group has seven tools. Beyond `get_lineage` and `get_all_sources`, it reaches parts of a dbt project that the listing's summary sentence leaves unnamed. Macros have a pair of tools, `get_all_macros` and `get_macro_details`. Exposures also have a pair, `get_exposures` and `get_exposure_details`. Seeds have one, `get_seed_details`.

All fifteen names in these two groups begin with `get_`. The marketplace page gives them as names only, without parameters or descriptions.